Whether an application reaches Claude through AWS, Google Cloud, Microsoft or Anthropic directly, it can run an agent that reasons after each tool result. On AWS the options are Amazon Bedrock, including bedrock-runtime, and Claude Platform on AWS. Claude Models on Google Cloud qualifies in both its Anthropic managed and Google managed forms. Microsoft Foundry and the Claude API complete the set. All of them are marked stable for thinking across tool calls, the feature that Anthropic's inventory agent tutorial demonstrates.